**`compaction` block with a call in progress: the next request's contents**

A `compaction` block is produced by compaction at a token threshold, the `compact_20260112` edit on the Claude Messages API. On a message thread (beta, `message-threads-2026-08-12`) that sends this edit, check at the block whether an async tool call is still running. If one is, the next request changes as follows:

- It omits `thread` and contains the full conversation.
- It still sends the `compact_20260112` edit.
- It keeps the messages that came before the block.
- It passes the block back after those messages.